**The credential for `auth.claude.com`**

When a back end that uses Linked billing (beta; charges Claude API requests to a customer's organization) calls `auth.claude.com`, it presents a JWT. That token comes from the developer's identity provider, and its audience is the app's **Expected audience**. In Anthropic's Linked billing samples, the developer either replaces the text `YOUR_CLIENT_ASSERTION_JWT` with the token or stores it in a file whose path is in `CLIENT_ASSERTION_FILE`. The name for this JWT is the client assertion.